**Where to register a company-wide connector**

Marcus has just taken over desktop administration at a logistics company. He wants Claude Desktop on 3P to reach the shipment tracker on every laptop, but he can't tell where such an entry belongs.

He needs a managed MCP server, a connector that an administrator deploys to users' devices. He adds it wherever the company manages its configuration, and there are three such places:

- **Enterprise Admin Console:** open **Organization settings**, go to the **Connectors** page under **Desktop 3P**, and under **Managed MCP servers** click **Add > Blank**.
- **In-app configuration window:** go to **Connectors** and click **Add server**.
- **MDM or a bootstrap server:** add an entry to the `managedMcpServers` key.

Marcus's predecessor pushed the configuration through MDM, so Marcus adds the shipment tracker as a new entry in `managedMcpServers`.